The 2026 Agentic Coding Trends Report is Anthropic's forecast of eight trends in agentic coding, the practice of developing software with AI agents that write code. Anthropic sorted the eight predictions into three categories. Foundation trends change how development happens. Capability trends expand what agents accomplish. Impact trends affect business outcomes. The company described this structure in the article that introduced the report on January 21, 2026.